**So I dropped Zoom's UI Toolkit into my page and it looks completely plain, no styling at all. What did I miss, and is there anything else that beginners tend to forget?**

The likely omission is the stylesheet. The Zoom plugin's pre-built video UI guide warns that an app using the Zoom Video SDK UI Toolkit must import `videosdk-zoom-ui-toolkit.css`, or the UI will be unstyled. Its React example loads the file like this:

```typescript
await import('@zoom/videosdk-ui-toolkit/dist/videosdk-zoom-ui-toolkit.css');
```

Cleanup is another gotcha that the guide lists. Always call `destroy()` when the component unmounts, which prevents memory leaks.